**Q: I'm new to skill-creator and trying to picture what happens once a blind comparison ends. What does the analyzer actually do, and in what order?**

Once the blind comparator has chosen a winner between two skills' outputs, the Post-hoc Analyzer agent in Anthropic's skill-creator plugin (`anthropics/claude-plugins-official`) follows an eight-step process:

1. Read the comparison result.
2. Read both skills.
3. Read both transcripts.
4. Analyze instruction following.
5. Identify winner strengths.
6. Identify loser weaknesses.
7. Generate improvement suggestions.
8. Write the analysis results.

The first three steps gather the evidence, and steps four through seven interpret it. In the last step the agent saves a structured analysis to `{output_path}`, the location passed to it through the `output_path` parameter in its prompt.